An IT administrator, Gloria, learns that staff add AI tool servers to their laptops by clicking links. When she asks one employee what the link ran, he has no idea, because the app showed him nothing.

SEP-1024, a Model Context Protocol (MCP) proposal created on 2025-07-22, names both problems as attack vectors of one-click local MCP server installation. Silent command execution means the MCP client can automatically run commands embedded in a configuration without the user reviewing or consenting to them. Lack of visibility means users have no insight into what is executing on their systems, which opens opportunities for data exfiltration, system compromise and privilege escalation. Gloria can check whether the MCP clients her staff use show the exact command and wait for approval before installing, which is the control SEP-1024 requires.